**Q: The compromised MCP tunnel is already archived in Claude Enterprise, so why bother deleting the old credentials from my cluster? Can't I just install over them?**

Delete them first. The purpose of the deletion is to keep a new install from using the old certificate authority (CA) again, and the replacement tunnel needs new tokens and a new CA.

When you run the deletion, use the install's own cluster context, name, and directory. Helm commands for the tunnel stack use the name `mcp-tunnel` by default, so an install with another name needs that name substituted in each command. On Docker Compose, the target is the `data/` directory of that particular install, deleted by its full path. Check which install you are pointing at before running anything.